**Q: What does the startup code for a C++ Zoom Meeting SDK bot on Linux look like, up to the point where it logs in?**

Startup has two steps in the quick start of the Zoom plugin's `meeting-sdk/linux` skill: initialize the SDK, then authenticate with the JWT generated from the app's Client ID and Secret.

```cpp
#include "zoom_sdk.h"

USING_ZOOM_SDK_NAMESPACE

InitParam init_params;
init_params.strWebDomain = "https://zoom.us";
init_params.enableLogByDefault = true;
init_params.rawdataOpts.audioRawDataMemoryMode = ZoomSDKRawDataMemoryModeHeap;
InitSDK(init_params);

AuthContext auth_ctx;
auth_ctx.jwt_token = your_jwt_token;
CreateAuthService(&auth_service);
auth_service->SDKAuth(auth_ctx);
```

The `InitParam` sets the web domain to `https://zoom.us`, enables logging by default and selects heap memory mode for raw audio before `InitSDK` runs. Authentication then places the token in `AuthContext.jwt_token`, creates the auth service with `CreateAuthService` and passes the context to `SDKAuth`.